Asked to create a React component or build a landing page, Claude can recognize that frontend design guidance is relevant, load it and apply it just-in-time. This depends on two things being in place: the guidance documents themselves and the tools needed to read them. Anthropic's November 12, 2025 article "Improving frontend design through Skills" uses this case to show how Claude autonomously identifies and loads skills according to the task.